**I keep seeing a reference to an Epic executive talking with someone from Anthropic. Who were they, and where did it happen?**

The executive was Seth Hain, SVP of R&D at Epic, the company behind MyChart. He sat down with Jonathan Dahlberg, who heads Anthropic's applied AI team. The setting was Anthropic's event "The Briefing: Enterprise Agents", at which leaders from some of the world's largest organizations described how they were scaling AI adoption. Their conversation covered three things: how Epic was deploying AI, what had surprised the company along the way, and what lay ahead for healthcare in 2026. Anthropic published it as a customer Q&A, edited for length and clarity.